**I assumed the Lawtern plugin for Claude is just a data connection with nothing else in it. Is that correct?**

No, it has two parts. The first is a connector named Lawtern, an MCP connector that connects to mcp.lawtern.com and supplies what the marketplace listing calls verified sources of Polish and EU law: legislation, case law, decisions, registers and calculators. The second is a package of law-firm skills ("pakiet skilli kancelaryjnych" in the Polish description), which covers research, entity verification, and the analysis and editing of contracts. Adding the Lawtern plugin to Claude therefore gives you both the connection and the skills. The listing adds that answers are informational and do not constitute legal advice.